A student making an open-source contribution to Anthropic's Terraform provider gets a terse report back from the compatibility check and cannot tell what its parts mean:

```
✗ reference  anthropic_beta_agent  [validate] — parts/output.t0_49
      tools.agent_toolset_20260401.configs.name — Unsupported attribute: This object does not have an attribute named "name".
```

This is a finding from `tfcompat`, the tool in anthropics/terraform-provider-anthropic that reports what a new build of the provider treats worse than an old one. The first line shows four things: the kind, the resource type, the stage, and the file. Here the kind is `reference`, the resource type is `anthropic_beta_agent`, the stage is `validate`, and the file is `parts/output.t0_49`.

The indented lines below it hold either Terraform's message or the values that differ. In this finding it is Terraform's message, which says that the object has no attribute named "name".